A podcast-production tool wants to label every moment its agent wakes up with a cause. The first draft has one label for messages, "producer wrote something," and several wake-ups don't match any producer input.

The label set is too small. In a Claude Managed Agents session with async tools (beta, header `managed-agents-2026-04-01`), an arriving message is one of the things that ends the agent's wait, and messages have two origins: your application, or the session itself. Those from inside the session come in three kinds:

- a reply from a subagent
- a follow-up sent by the primary thread
- the notice that a workflow run has ended

The tool should allow for all three alongside producer input. A subagent returning show notes is a message, even though nobody outside the session sent anything.